**Q: I keep taking a screenshot, opening it in a separate image editor to circle the broken button, and then attaching it for Claude Code. It's tedious. Can Claude Desktop do the markup itself?**

It can. Claude Desktop v1.24012.0 (2026-07-21) added screenshot annotation to the composer in Code, the box where you write your message. The steps are:

1. Click the staged image, meaning an image you have added to the composer but not yet sent.
2. Open the pencil.
3. Draw with the pen, shapes, text, and colors.

The annotation happens before sending, so you can circle the broken button and label it, then send the message.